When a subagent hits an API error like a rate limit or an overload and waits before trying again, a TypeScript Agent SDK app on v0.3.214 or later hears about each attempt. The Agent tool's non-heartbeat `tool_progress` message then includes an object with `agent_id`, `attempt`, `max_retries`, `retry_delay_ms`, `error_status` (a number or null) and `error_category`. That object is `subagent_retry`. The kind of subagent running, such as `general-purpose`, is named in `subagent_type`, which has the same version requirement.

```typescript
if (message.type === "tool_progress" && message.subagent_retry) {
  const { attempt, retry_delay_ms } = message.subagent_retry;
  console.log(message.subagent_type, attempt, retry_delay_ms);
}
```